**Trying to cache halfway through four clicks**

While tuning an agent that posts property listings through a desktop program, an estate agency's developer makes two caching attempts. He tucks a cache marker under the `screenshot` settings, and he marks the second of four results from a single turn.

Prompt caching with Claude's computer use toolset has a rule for each case. In the tool definition, `cache_control` is entry only: it sits on the `computer_toolset_20260801` entry, not on a member inside `configs`.

```json
{
  "type": "computer_toolset_20260801",
  "cache_control": { "type": "ephemeral" }
}
```

The four calls form a batch, meaning several member `tool_use` blocks in one turn. A breakpoint on any `tool_use` or `tool_result` block within a batch takes effect where that batch ends, so his marker on the second result acts after the fourth.